# Reading a logged reply: where the answer is and what each claim rests on

Below is an abridged log entry from a Claude Messages API call to `claude-opus-5-6`, with `cited_text` and `title` left out for space. The request contained two `search_result` blocks with citations enabled: a product overview in the opening user message, and a pricing page returned later in a `tool_result`.

```json
[
  {"type": "text", "text": "Here's what I found about Acme Dashboard:\n\n**What it does:** "},
  {"type": "text", "text": "Acme Dashboard is a monitoring tool...",
   "citations": [{"type": "search_result_location",
     "source": "https://docs.company.com/overview",
     "search_result_index": 0, "start_block_index": 0, "end_block_index": 1}]},
  {"type": "text", "text": "\n\n**Available plans:** "},
  {"type": "text", "text": "Acme Dashboard is available on the Starter plan...",
   "citations": [{"type": "search_result_location",
     "source": "https://docs.company.com/pricing",
     "search_result_index": 1, "start_block_index": 0, "end_block_index": 1}]}
]
```

The first thing to notice is the rhythm of the array. Blocks one and three have no `citations` field and serve as lead-ins, while blocks two and four hold the sourced claims. A logger that stored only the first block would capture an introduction with no answer, and one that kept only cited blocks would lose the headings. Reconstruct the reply from every text block in the assistant `content`.

Next, trace the indexes. Numbering begins at 0 and runs over all `search_result` blocks in the order the request presents them. It does not restart inside a tool result, which is why the overview is 0 and the tool's pricing page is 1 even though it is the first result that tool returned.

Finally, both citations span block 0 up to, but excluding, block 1. Each of these results contains a single text block.